**Keeping batches from sharing a cache**

Batches did not share a cache in the runs behind the Claude Cookbooks latency cookbook, because its authors opened each batch's system prompt with a one-line session label that changed every round. That label determined the batch's shuffled order too, and `run_task()` in the notebook omits it. A round covered every task once per setting. Not all attempts were counted: those whose first call met a cold cache are one example of the exclusions, which are listed and tallied in `results/README.md`. This procedure describes the authors' sweep over the `desk_agent` eval.